The **Claude's connectors** tab and a bundle of its own are the two ways to use one Claude Tag credential in several Slack workspaces or channels. On the tab, a service's first credential is on in every workspace and channel as soon as it's saved, so the admin should choose its places under **Assign access** on the connector's page right after saving. With the bundle route, the admin adds the connector to a bundle that holds nothing else, then adds each place that needs the service under **Where it applies**.